A mod in Claude Code is a plugin that runs code inside Claude Code itself, with the permissions of the user who installed it. Because of where it runs, a mod can do more than the other parts of a plugin. It sees each prompt and each tool call, it can change them, and it can allow or deny a tool call before a permission prompt appears. Mods aren't sandboxed, and they are on by default in Claude Code v2.1.286 and later.